**How a workflow run ends in Claude Managed Agents**

Claude Managed Agents is a beta API, and the SDKs send its `managed-agents-2026-04-01` header automatically on `client.beta.agents.*` and `client.beta.sessions.*` calls. With dynamic workflows, an agent can start a *workflow run* to handle work with many pieces, such as hundreds of documents. The run's last status event is always `workflow_run.status_ended`, and its `result` is a union on `type`, so a client reads `result.type` before any other field.

- `completed`: the workflow finished. This does not mean the work passed.
- `stopped`: either the agent stopped the run or the session was archived, and the event doesn't say which.
- `error`: the run couldn't finish.

More values can be added, so an unknown one is treated as a run that ended some other way.

Only the `error` result carries `result.error`, and the event has no top-level `error` field. The object holds a `type` and a `message`. The message is a short sentence written by the server with no content from the run, so it is safe to log.

| `result.error.type` | Meaning |
|---|---|
| `timeout_error` | The run's lifetime passed |
| `program_error` | The workflow failed |
| `thread_limit_error` | The run went over its thread limit |
| `unknown_error` | The server couldn't continue the run, the run went over one of the server's further limits on a workflow, or the session terminated on an unrecoverable error |

This list can also grow. An unrecognized error type counts as a generic failure, and `result.type` is still `"error"`.

After `workflow_run.status_ended`, the server sends the agent an *ending notice*, and the agent takes a turn on it. The notice is not an event on any stream, so a client that waits for an `agent.thread_message_received` from the run is waiting for something that won't arrive.